Artifacts, when enabled in Claude, stay reachable regardless of the network egress setting that controls internet access for code execution and file creation. Claude can read the artifacts a user can open and can save to many of them, including shared and public ones. As a result, Claude could be tricked into saving data to an artifact that other people can open. Organizations should evaluate their artifact sharing settings separately from network egress.